A podcast platform keeps a table of uploaded transcripts, keyed by the ID that each upload returned. Later it reads the file ID from a Claude Managed Agents session to work out which episode the agent was given, and the lookup finds no row.

Nothing is broken on the platform side. When a session is created with a file in its `resources`, Managed Agents makes a session-scoped copy, and that copy has its own `file_id`.

```ts
const uploaded = await client.beta.files.upload({ file })
const session = await client.beta.sessions.create({
  /* ... */
  resources: [{ type: 'file', file_id: uploaded.id, mount_path: '/episode.txt' }],
})
// session.resources[0].file_id !== uploaded.id
```

In this TypeScript example, `uploaded.id` identifies the original file and `session.resources[0].file_id` identifies the copy. The podcast app can record `uploaded.id` beside `session.id` at creation time instead of expecting the two file IDs to match.